Churn risk on a Salesforce renewal opportunity at Canto gets an AI-generated score drawn from signals such as product usage, support tickets, customer calls, and external intent data, which Claude pulls together. An account manager's confirmation of the risk starts a tailored mitigation plan with owners and escalations, and that person's feedback serves as training until accuracy is high enough for the confirmation to be automated. CEO Wain Kellum, speaking to Anthropic, called this agent the Canto Risk Bot.